**Q: Where do I find audit logs for Claude Code in Claude Console? And can I see what happened in a local CLI session?**

Claude Console/API has no audit log support. Claude Code itself does support OpenTelemetry, which a Console organization can use, but Console provides no audit log.

Claude Enterprise offers audit logs and also the Compliance API, which includes audit log events. As for your second question, transcripts of local CLI sessions and Desktop sessions are available through the Compliance API for Enterprise plans. A team that needs either audit logs or those transcripts is looking for Claude Enterprise features.